Making the link in a Claude Enterprise invitation email stop working is possible as long as the invite is `pending`. After the person has accepted, withdrawal gets a 400 and the way to undo access is to remove the member. An invite that has `expired` also gets a 400. Withdrawal is the Admin API request `DELETE /v1/organizations/invites/{invite_id}`, sent with a key that has `write:members`, and the Python SDK wraps it as `client.organization.invites.delete`:

```python
client = anthropic.Anthropic()

deleted_invite = client.organization.invites.delete("invite_01QrStUvWxYzAbCdEfGhIj")
```